**How to connect Claude to ShipHero and start checking warehouse activity**

These steps cover ShipHero MCP, a plugin in the Claude marketplace on claude.com.

1. **Confirm the prerequisite.** You need a ShipHero account with API access enabled. ShipHero MCP connects to the ShipHero Public API, the programming interface through which the plugin works with your account.

2. **Add the plugin.** The marketplace listing for ShipHero MCP has an "Add to Claude" link, which opens in a new tab.

3. **Sign in.** Authorization uses your ShipHero credentials.

4. **Pick an access level.** During authorization you choose one of two options, read-only or read-write. Write access is optional.

5. **Ask Claude about your operations.** Once connected, you can have Claude do any of the following in ShipHero:
   - look up inventory by SKU (stock keeping unit, the identifier of an item)
   - review unfulfilled orders
   - investigate holds
   - track shipments
   - check purchase orders and returns

A first session might begin with a request to look up the inventory for a particular SKU, followed by a request to review the orders that are still unfulfilled. If an order is on hold, you can ask Claude to investigate the hold, and for an order that has shipped you can ask Claude to track the shipment. All of these requests are checks on warehouse activity, and the listing presents them separately from the actions that depend on write access.